**Before my nightly job submits customer transcripts to `claude-opus-5-6`, I'd like to log how big each one is in tokens. Is there a Java call for that, and what type does it give me?**

Yes, it is `client.messages().countTokens(...)` in the Claude Java SDK. The method takes its own parameter class, `MessageCountTokensParams`, on which you set the model and add the messages to be measured. Calling `.inputTokens()` on the result gives you a `long`.

```java
import com.anthropic.models.messages.MessageCountTokensParams;

long tokens = client.messages().countTokens(
    MessageCountTokensParams.builder()
        .model("claude-opus-5-6")
        .addUserMessage(transcript)
        .build()
).inputTokens();

System.out.println("Input tokens: " + tokens);
```

Here `transcript` is the string you intend to send as the user message. The number is the count of input tokens in that request, and it can go directly into your log line.